**Q: So my webhook handler is running happily on my laptop, but I need Zoom to be able to reach it from the internet. What's the recommended way to do that while I'm developing?**

The testing guide in the Zoom plugin for Claude (Anthropic's knowledge-work-plugins repository) recommends ngrok, which exposes a local development webhook server to the internet through a tunnel. Install it, start your server, then open the tunnel in another terminal:

```bash
# Install ngrok
npm install -g ngrok

# Start your local server
node server.js  # Running on port 3000

# In another terminal, create tunnel
ngrok http 3000
```

ngrok prints a forwarding line such as `https://abc123.ngrok.io -> http://YOUR_DEV_HOST:3000`. Take that HTTPS address, add `/webhook`, and enter it as the webhook URL in Zoom Marketplace. With the sample address, that gives `https://abc123.ngrok.io/webhook`.